The teaser skill in the Investment Banking plugin (Anthropic's anthropics/financial-services repository) gives advice on both wording and numbers for an anonymous sell-side teaser. Language should be aspirational but accurate, and words like "leading", "differentiated" and "high-growth" are fine only if they are true. Financial detail should be sufficient to qualify serious buyers, but not so extensive that tire-kickers, meaning parties who are not serious buyers, waste time.